Two different questions tell Claude's limits apart. If the issue is how far one chat can grow in depth and complexity before it outruns the context window, Claude's working memory for that chat, the person is dealing with a length limit. If the issue is the total amount of Claude use over a period of time, counted across every conversation, it is a usage limit.